A flower wholesaler's new IT hire inherits shell scripts that manage Claude in Slack through the `ant` CLI, on a machine that nobody has updated in a while. Several commands fail, and she doesn't know where to begin.

For the Claude Tag API, a beta for Claude Enterprise organizations, troubleshooting starts with the tooling: anyone calling it with an SDK or the `ant` CLI first installs the latest version.

If errors remain, they follow the standard Claude API error shape. Where one HTTP status has several causes, the response can hold `error.details.error_code`, a value such as `api_key_scope_missing` that she looks up in the API's list of error codes. The field isn't always there. With no code, she goes by the status, so a `401` sends her to the `x-api-key` header. A code that isn't listed is also handled by its HTTP status.